**The 1,000-item ceiling for mid-session system text**

One thousand text items is the most that a single mid-session system message can hold in Claude Managed Agents (beta), and one item is the fewest. You can therefore split runtime context into several pieces within one event. The range applies to the `content` field of the `system.message` event, written `Content` in C# and Go, on models that support mid-conversation system messages. A two-item value in Python:

```python
content = [
    {"type": "text", "text": "Answer as a release manager."},
    {"type": "text", "text": "Keep status reports to five lines."},
]
```